**Q: We spent hours on a problem and never found the cause. I figure that stays out of the On-Call Kit's `lessons.md`, since nothing was resolved?**

It belongs there if the trail is worth keeping. Anthropic's On-Call Kit (anthropics/oncall-kit) has an investigation entry for long or inconclusive investigations, and it exists so that no future session re-walks the same dead ends. The entry opens with a heading and a table that marks each check ✅ or ❌ with a link:

```
## {{date}} · Investigation: {{what}} · #{{tag}} · {{thread link}}
| step | result |
|---|---|
| {{check run}} | {{✅/❌ + link}} |
```

Four fields follow the table: Checked out on paper, Could not verify, Rabbit holes eliminated, and Confidence.